Before upgrading the `anthropic` crate, a Rust developer may want to know what a new version number implies for existing Claude API code. While Anthropic's Rust SDK remains in beta and below 1.0, even a minor version bump may break things. The rules that its version numbers follow are those of SemVer (semantic versioning) as defined by Cargo, Rust's package manager.